A marketing manager gets a signup number from a chat-based analytics agent and cannot tell where it came from or whether it is current. Anthropic's data team handles this problem for its internal Claude analytics agent with a provenance footer attached to every response. The footer states three things: which source tier the answer came from (semantic layer › curated reference › raw table), how fresh the underlying data is, and who owns the model. In its June 2026 article on self-service analytics, the team is direct about the limit: the footer doesn't make the answer more correct. Its job is to help the person reading the response judge how much to trust it. With such a footer, the manager could see the tier, the freshness and the owner next to the number.